**What a failing hook means in the Claude Agent SDK**

A hook in the Claude Agent SDK is a callback function that runs when an agent event occurs, for example just before a tool call (`PreToolUse`). Callbacks can fail, and the SDK's default on most events is to carry on. When a callback throws, or returns output that doesn't pass validation, the action proceeds and your application receives an `SDKInformationalMessage` warning tagged `hook_callback_failed`. Python applications find that value by reading `tag` from `SystemMessage.data`.

The consequence is largest for guards. A `PreToolUse` callback written to stop dangerous commands stops nothing if it crashes, because the tool call moves on to the normal permission flow.

Failure covers more than exceptions. A callback that returns nothing at all, such as one with a branch that lacks a `return`, is also treated as failed. The correct way to express "no opinion" is the empty object `{}`.

The default can be reversed per matcher, the object that pairs a pattern such as `"Bash"` with its callbacks. Setting `onFailure: "block"` in TypeScript, or `on_failure="block"` in Python, makes a failure block the action. The option needs TypeScript Agent SDK v0.3.317 or later, or Python Agent SDK v0.2.177 or later. Once it is on, a branch with no `return` blocks the action too.

The option has limits. Four events disregard it entirely: `Stop`, `SubagentStop`, `TaskCompleted` and `TeammateIdle` let the action go ahead even though the callback failed. `PermissionRequest` and `PostToolUse` also don't always block, the first because of timing and the second because its tool has already run.